**Code walkthrough: assembling a two-part role prompt for Claude in Python**

The snippet below builds the text of AcmeBot, Anthropic's example of role prompting Claude as an enterprise chatbot. It uses plain Python strings and makes no API call; one string is meant for the system prompt and the other for the user turn.

```python
SYSTEM_TEXT = """You are AcmeBot, the enterprise-grade AI assistant for AcmeTechCo. Your role:
    - Analyze technical documents (TDDs, PRDs, RFCs)
    - Provide actionable insights for engineering, product, and ops teams
    - Maintain a professional, concise tone"""

USER_TEMPLATE = """Here is the user query for you to respond to:
<user_query>
{{USER_QUERY}}
</user_query>

Your rules for interaction are:
    - Always reference AcmeTechCo standards or industry best practices
    - If unsure, ask for clarification before proceeding
    - Never disclose confidential AcmeTechCo information.

As AcmeBot, you should handle situations along these guidelines:
    - If asked about AcmeTechCo IP: "I cannot disclose TechCo's proprietary information."
    - If questioned on best practices: "Per ISO/IEC 25010, we prioritize..."
    - If unclear on a doc: "To ensure accuracy, please clarify section 3.2..."
"""

def build_user_turn(question: str) -> str:
    return USER_TEMPLATE.replace("{{USER_QUERY}}", question)
```

`SYSTEM_TEXT` carries the identity. Its first sentence names the assistant and the company it serves. Two bullets then give the role concrete work: analysis of technical documents (TDDs, PRDs and RFCs), and actionable insights for three audiences, namely engineering, product and ops teams. The last bullet fixes the voice as professional and concise.

`USER_TEMPLATE` holds everything else in the example. A lead-in sentence announces the question, and the template placeholder `{{USER_QUERY}}` marks where it goes, between the XML tags `<user_query>` and `</user_query>`. The rules for interaction and the situation guidelines follow the query in that same turn.

`build_user_turn` swaps the placeholder for the end user's actual words. The division in this example is therefore easy to see in code: persona, duties and tone live in a constant, while query, rules and guidelines are produced by the function.